# Two URLs, one segment apart: `/versions/{version}` and `/versions/{version}/content`

Claude Enterprise administrators who use the Plugins API meet two similar paths under `/v1/organizations/plugins/{plugin_id}`. Both are `GET` requests, and both accept an Enterprise Admin API key with `read:plugins`. They differ in input and output.

| | `/versions/{version}` | `/versions/{version}/content` |
| --- | --- | --- |
| Returns | One version object | The stored `.zip` (`application/zip`) |
| Version ID accepted | Yes | Yes |
| `latest` accepted | Yes | No |

On the shorter path, `latest` stands for the version that the plugin's `latest_version_id` identifies at the moment of the request. The Python SDK calls this path with `retrieve`:

```python
client = anthropic.Anthropic()
plugin_id = "plugin_01Hq3vX8kZcN2mB7pR4tY9wL"

version = client.organization.plugins.versions.retrieve(
    "latest",
    plugin_id=plugin_id,
)
print(version.id, version.manifest_version)
```

The longer path needs a real ID and streams the archive to disk:

```python
version_id = "pluginver_01Km7tL4pR9xF5sU2zV3jP6q"

with client.organization.plugins.versions.with_streaming_response.download(
    version_id,
    plugin_id=plugin_id,
) as response:
    response.stream_to_file(f"{plugin_id}_{version_id}.zip")
```

Three properties of the archive matter in practice. First, the content scan does not gate it: a version withheld from members downloads like any other, which makes review possible. Second, the status is weak evidence of success. A download that was cut short can still report `200`, and the response gives no archive size to compare against, so open the zip before relying on it. Third, the API serves the archive exactly as it was stored. If the plugin is organization-owned and lives in a `manual` marketplace, that zip can go back up untouched as a new version, as long as it satisfies the upload requirements in force at that time.